A city transit app needs its route data importer rebuilt from start to finish, a job that its developer estimates at two weeks. An attempt with an earlier model stalled: the requirements were fuzzy, the work was long, and the pieces depended on one another.

Claude Fable 5 is the model to try on it. It takes on problems that were too complex, long-running, or ambiguous for prior models, and it is particularly effective at end-to-end work that takes a person hours, days, or weeks. More broadly, it is generally more capable than prior models on almost all tasks.

The developer can therefore hand Claude Fable 5 the importer as a whole job. Autonomous runs on this model can extend for hours, so the surrounding code should be prepared for a long run.